An energy forecasting service written in Python already uses `AsyncAnthropic`, and its forecast tool is marked with `@beta_async_tool`. The maintainer assumes this lets Claude chat with the grid analyst while a ten-minute forecast runs, yet Claude still says nothing until the forecast returns.

The names are similar, but the features are unrelated. `AsyncAnthropic` and `@beta_async_tool` concern async functions in the application's Python code. Async tools on the Claude Messages API concern what the conversation contains: the application answers a slow call right away, Claude keeps working, and the real result is sent later.

For the forecast, that means declaring the wait tool in `tools` and answering the call with a running result:

```json
{ "type": "wait_20261101", "name": "wait" }
```

```json
{ "type": "tool_result", "tool_use_id": "toolu_01", "content": "Forecast started.", "status": "running" }
```

When the forecast completes, another `tool_result` for `toolu_01` carries the numbers.